"Lay the foundation" is the first of three steps in Anthropic's approach to enterprise AI transformation, as described in the Enterprise AI Transformation Guide. In this step, organizations begin by building a solid AI foundation. The guide lists three things that the foundation includes: strategy development, stakeholder alignment and governance.